A quality assurance lead hears a proposal to trim her testing budget, on the theory that AI now produces code quickly and cheaply. She suspects the logic runs backward and looks for a company that has been through it.

Anthropic's Deepgram case study supports her view. At Deepgram, a voice AI startup that rebuilt its engineering on Claude, cheap code generation moved the constraint to validation. The company wrote more tests, not fewer, and engineering shifted from writing code to defining behavior and reviewing results.

An internal cohort analysis helps explain the choice. Regular and power Claude users produced durable code, meaning code that stayed in the codebase, at roughly 4–10x the rate of non-users. The heaviest use, however, drove about 9x higher churn. Deepgram responded by setting test-coverage standards for Claude-generated code higher, not lower.